The `anthropic-java-core` artifact exposes `AnthropicClient`, `AnthropicClientAsync` and their implementation classes in the Anthropic Java SDK. All of these are able to work with any HTTP client. The artifact contains the SDK's core logic, and OkHttp is not among its dependencies. The OkHttp-based classes live in a separate artifact named `anthropic-java-client-okhttp`.